**`meeting:write:admin` compared with `meeting:write:meeting:admin`**

`meeting:write:admin` is a classic Zoom OAuth scope, and it is broad: it includes create, update, delete, settings and more. Its granular counterpart `meeting:write:meeting:admin` allows only creating and updating meetings. The partner-built Zoom plugin's OAuth scopes-architecture guide, in Anthropic's knowledge-work-plugins GitHub repository, uses this pair to recommend granular scopes, Zoom's newer and narrower permission format, for specific operations.

```javascript
// ❌ Classic (broad)
scope: "meeting:write:admin" // Includes create, update, delete, settings, etc.

// ✅ Granular (specific)
scope: "meeting:write:meeting:admin" // Only create/update meetings
```